`store.migrate_database_url` on Docker Compose and `migrate.database.url` in the Kubernetes server values file set the connection that the self-hosted Claude Managed Agents migration uses. They matter for upgrades from 0.17.0 or earlier. In those upgrades, a migration that connects through a pooler in transaction mode makes the migration or the server fail. Put a direct database connection in whichever of the two settings fits your platform, and make the change in the new release's files.